# Reference: three IDs in a programmatic tool calling exchange

With programmatic tool calling on the Claude API, code written by Claude calls your tools from a code execution container and pauses until you answer. The feature requires code execution tool version `code_execution_20260120` or later and a supported model, for example `claude-opus-5-6`. A paused response carries three IDs, each with its own job.

| Example ID | What it identifies | Where it appears again |
|---|---|---|
| `container_xyz789` | The container holding the paused code | The top-level `container` argument |
| `srvtoolu_abc123` | The `server_tool_use` block named `code_execution` | `caller.tool_id`, and the execution result |
| `toolu_def456` | The programmatic `tool_use` block | `tool_use_id` of your `tool_result` |

**Container ID.** In the Python SDK, pass `container="container_xyz789"` to `client.messages.create`. While programmatic calls are pending, a request without this ID is rejected.

**Server tool ID.** You resume the code by sending the whole conversation history with your result. The assistant turn that you replay keeps the `server_tool_use` block, along with the `tool_use` block that points to it:

```python
"caller": {"type": "code_execution_20260120", "tool_id": "srvtoolu_abc123"}
```

The same ID returns when the code finishes. It is the `tool_use_id` of the `code_execution_tool_result` block, which wraps a `code_execution_result` holding `stdout` (whatever the code printed), `stderr`, `return_code` (0 in a successful run) and `content`.

**Tool use ID.** Your reply quotes this one, not the server tool ID. The result travels as a string, here JSON:

```python
{
    "role": "user",
    "content": [
        {
            "type": "tool_result",
            "tool_use_id": "toolu_def456",
            "content": '[{"customer_id": "C1", "revenue": 45000}, ...]',
        }
    ],
}
```